**First time building a client-side tool finder for Claude. My ranking code picked a winner; what JSON hands that tool over?**

Send a standard `tool_result`, the same block you use for any tool you run yourself on the Claude API. Its `tool_use_id` is the ID of Claude's call to your search tool, and its `content` array holds `tool_reference` blocks that name the tools you chose:

```json
{
  "type": "tool_result",
  "tool_use_id": "toolu_your_tool_id",
  "content": [{ "type": "tool_reference", "tool_name": "discovered_tool_name" }]
}
```

Avoid the similarly named `tool_search_tool_result` format. That is the server-side format that Anthropic's built-in tool search uses internally, and a custom client-side implementation should always use `tool_result` instead.